**Partway through applying from our vendor's link, Anthropic's portal asked our government agency for a business check. Should I go ahead and run it to keep things moving?**

Hold off on starting it. When the Verification Portal, Anthropic's site for applying to programs, asks a government agency for a business check, the agency should first ask its Anthropic account team or contact Anthropic support. Reach out before you begin the check. Instructions for getting support are at https://support.claude.com/en/articles/9015913-how-to-get-support.

This guidance is for government agencies applying from a software vendor's link for zero data retention or Enterprise Frontier Safeguards (in beta) on the Claude requests they send through the vendor's product.